"Seven security projects for defenders to start now," by Anthropic's Michael Moore (December 18, 2026), suggests a metric for each project. For observability, it is how long a team takes to answer its 10 incident questions, the ones it would need answered in the first hour of an incident. For the estate map, it is the share of assets with a verified owner and a recent update. For resilience, it is how long it takes to rebuild a critical service from scratch.